**`ANTHROPIC_LIVE=1` in the anthropic-sdk-python tests**

`ANTHROPIC_LIVE` is the environment variable that turns on live tests in the Anthropic Python SDK's repository. Live tests are the ones that call a real endpoint, and they are skipped by default, so an ordinary run of the suite contacts no real endpoint at all. Setting the variable to `1` includes them in the run.

```sh
ANTHROPIC_LIVE=1 ./scripts/test
```